Putting the most capable model on every turn of an agent is safe but expensive. A mid-tier model is cheap until it commits to the one decision that needed more judgment. Developers usually close that gap by hand: they spot the hard case, bundle up the context, send it to a larger model and merge the reply into the run. Claude Managed Agents, used under the `managed-agents-2026-04-01` beta header, handles this escalation inside the session. The mid-tier model asks a stronger model for guidance mid-turn, and that stronger model is called the advisor.